**A session override rejected over geography**

A lead agent saves without trouble, and later a session-create override for it comes back with a 400 validation error. One cause in Claude Managed Agents (beta) is an override that changed a geography pin and left the lead out of step with an agent in `subagents.predefined_agents` or `workflows.predefined_agents`. The same validation runs when the agent is saved. The lead and all of its listed agents need one shared pin or no pins at all, and the value compared is `inference_geo` in each definition's `model`. These lists need `multiagent_20261001`, which Amazon Bedrock lacks.